**Our org admin setting allows Artifacts. Can I still turn the tool off for sessions on my Claude Code self-hosted runners, and skip one more egress rule?**

One variable does both. Set it in the runner's environment:

```
CLAUDE_CODE_DISABLE_ARTIFACT=1
```

With the value `1`, the Artifact tool is disabled in sessions regardless of the organization's admin setting. The outbound network requirement for `*.frame.claudeusercontent.com` is dropped as well, so you no longer need to allow egress to those hosts.

The variable is unset by default and is read from the environment only, with no CLI flag. Self-hosted environments are in public beta on Team and Enterprise plans.